A data analyst uses Claude's memory, so Claude carries context about his work into new conversations. One afternoon he needs help with his nephew's geography homework. He wants answers that aren't shaped by what Claude remembers about him, and he doesn't want geography to show up in what Claude remembers later.

An incognito chat, Claude's temporary conversation mode, separates the chat from memory in both directions. Starting one doesn't use Claude's existing memory, and the conversation won't be included in future memory entries.

He begins a new chat outside of a project and clicks the ghost icon in the upper right corner. Because incognito chats aren't saved to chat history and can't be reopened once closed, he copies out anything his nephew needs before ending the session.